**Does a cheaper model mean smaller documents?**

A nonprofit's grant-drafting tool runs on the legacy Claude Sonnet 5 and routinely loads very long application packets. Its volunteer developer wants to try other Claude models but fears that paying less will force her to chop the packets up.

Size is not the trade-off here. All four models in the current lineup match Claude Sonnet 5 with a 1M-token context window and 128K max output on the synchronous Messages API. Base prices per million tokens, input / output, are what vary:

- Claude Fable 5.2: $8 / $40
- Claude Opus 5.6: $4 / $20
- Claude Sonnet 5.6: $2 / $10
- Claude Haiku 5.5: from $0.10 / $0.50

Claude Sonnet 5.6 matches her present base rate, Opus 5.6 doubles it, and Fable 5.2 quadruples it. The Haiku 5.5 figures are starting prices.